**I came across something called iHatePosting in the Claude marketplace. What is it, and is it one of Anthropic's own?**

It comes from an individual maker. The Claude marketplace lists iHatePosting as a plugin and credits Parag Hasmukhbhai Gajera as the person who made it. The listing describes the plugin as a social media automation skill for the iHatePosting CLI, where CLI stands for command-line interface, a tool operated with typed commands. In other words, the plugin and the command-line tool share the name iHatePosting, and the skill is built for automating social media work with that tool. The marketplace listing also offers a link for viewing the plugin's source.